**Q: I use Jujutsu for version control. I heard Claude Code now keeps its searches out of the `.jj` folder. Is that right?**

That's right. Claude Code 2.1.86 added `.jj` to its VCS (version control system) directory exclusion lists, along with `.sl`. The first holds Jujutsu metadata and the second holds Sapling metadata. With both on the lists, the Grep tool and file autocomplete don't descend into those directories. If you work in a Jujutsu or Sapling repository, 2.1.86 is the version where this behavior begins.